`storeconnect-liquid` is the skill in the Claude marketplace plugin StoreConnect Agent Skills for writing StoreConnect Liquid template logic and reading record data. It covers Drops and their exact attributes, as well as search pages. The tags within its scope include `{% query %}`, `{% cache %}`, `{% component %}`, `{% paginate %}` and `{% update %}`.